A contractor joining a biotech project is given the address of the client's configuration server and enters it into Claude Desktop on his own laptop. At launch a prompt asks him to approve settings from that server. He picks Quit, reopens the app hoping to get past it, and sees the same question.

This is the intended behavior in third-party (3P) deployments since Claude Desktop v1.32352.0 (2026-08-17). His address is a locally configured bootstrap URL, as opposed to one set by device management. That release made the settings from such a URL that need user approval apply all or nothing. None of them takes effect until the user chooses Allow. Quit closes the app, and the prompt returns at the next launch.

There is no partial acceptance, so if the contractor trusts the client's server, he chooses Allow to bring those settings into effect.